Scripts inside HTML files opened in Claude Desktop's SSH or WSL sessions can be stopped without giving up external browsing. The control works in the Browser pane from Claude Desktop v5.1231.0 and in the file pane from v7.37095.0. Placing it on the remote host or inside the WSL distribution has no effect, because Desktop doesn't look for it there. The managed setting is `disableRemotePreviewScripts`, and only a real boolean counts, not the string `"true"`:

```json
{ "disableRemotePreviewScripts": true }
```